**Enabling a connector for a Team or Enterprise organization in Claude**

*Q: I own our Claude Team workspace. I added a connector for everyone yesterday, yet people say Claude still can't see their data. What did I miss?*

Probably nothing on your side. On Team and Enterprise plans, a connector that isn't already enabled has to be enabled by an Owner or Primary Owner before members can use it. To do that, click "Browse connectors," pick the connector from the list, and click "Add to your team."

That step makes the connector available, but it gives nobody access automatically. Each member still has to authenticate with the service individually. Ask your teammates to open the connector, connect it and complete the authentication prompts. Auto-connect, a separate option, authorizes a connector once for the whole organization instead.